# Worked example: retiring a test memory store on Google Cloud (Anthropic managed)

A developer has finished an experiment and wants to remove its memory store. She reaches Claude through Google Cloud (Anthropic managed) and uses the beta Delete a Memory Store endpoint. The deletion is permanent and includes the store's memories and memory versions, so she first confirms that nothing in the store is still needed.

The endpoint has a single path parameter, the string `memory_store_id`. She places her store's `memstore_...` ID in `MEMORY_STORE_ID`, and it becomes the last segment of the URL. Her project and workspace ID fill the earlier segments:

```bash
curl https://claude.googleapis.com/v1/projects/$ANTHROPIC_GOOGLE_CLOUD_PROJECT/locations/global/workspaces/$ANTHROPIC_GOOGLE_CLOUD_WORKSPACE_ID/invoke/v1/memory_stores/$MEMORY_STORE_ID \
    -X DELETE \
    -H 'anthropic-version: 2026-10-21' \
    -H 'anthropic-beta: agent-memory-2026-07-22' \
    -H "Authorization: Bearer $(gcloud auth application-default print-access-token)"
```

The shell runs the `gcloud` command first and inserts the access token into the `Authorization` header.

Of the endpoint's three optional headers, her request sends two. `anthropic-version` takes a string and `anthropic-beta` takes an array of `AnthropicBeta` values, here only `agent-memory-2026-07-22`. The third, the string header `anthropic-workspace-id`, is absent from the Google Cloud example, where the workspace is named in the path.

The confirmation, a `BetaManagedAgentsDeletedMemoryStore` object, gives the deleted store's ID in two fields. She records the value of `memory_store_id` in her notes and ignores `id`, which holds the same ID but is deprecated in favor of `memory_store_id`.